**Before I write a paging loop for Anthropic's Files API, does the Python SDK already handle pagination?**

It does, so the loop is unnecessary. Iterate the result of `client.files.list()` directly and the SDK auto-paginates across all pages:

```python
import anthropic

client = anthropic.Anthropic()

total_bytes = 0
for f in client.files.list():
    total_bytes += f.size_bytes
print(f"Stored: {total_bytes} bytes")
```

The trap is `.data`. Reading `.data` on the list result gives you the first page only, so a total computed from it would miss the files on later pages. Use `.data` only when the first page is all you want. Listing files is free, and `client.files` works without a beta header on Python SDK 0.124.0 or later.